To show blocked users nothing beyond your AI security server's own `deny_reason`, you have to switch off the message that Inference hooks append to denial errors. Skipping the custom text won't do it, since a Claude Enterprise organization with none configured gets a built-in default that tells the user to contact their administrators. The appended text is the **Custom blocked prompt message** in the Inference hooks settings.